An event planner has a slide with three decorative shapes and wants to know which highlight colors match Anthropic's look, and in what order. The answer is in the `brand-guidelines` skill, a set of custom instructions for Claude that Anthropic's November 19, 2025 article "How to create Skills" prints as an example. It lists three accent colors:

```
- Orange: `#d97757` - Primary accent
- Blue: `#6a9bcc` - Secondary accent
- Green: `#788c5d` - Tertiary accent
```

The skill applies accent colors to non-text shapes and cycles through orange, blue and green. Its stated purpose is to maintain visual interest while staying on-brand. For the planner's three shapes, following that cycle means `#d97757` for the first, `#6a9bcc` for the second and `#788c5d` for the third.